# Decision Guide: What to Check in a Zoom Meeting SDK Linux Bot

These cases draw on the Meeting SDK Linux scenarios guide in the partner-built Zoom plugin, which is published in the GitHub repository anthropics/knowledge-work-plugins.

**If the bot needs to authenticate when it joins a meeting,** handle fallbacks in the order that the guide's resilient bot checklist gives: OBF token, then ZAK token, then password. In the guide's join example, the OBF token goes in `app_privilege_token` (v5.15+) or in `onBehalfToken` (some versions), the ZAK token goes in `userZAK`, and the meeting password goes in `psw`. The example says to check whether those token fields exist in your SDK version.

**If a token is approaching expiry,** regenerate it beforehand. The checklist says to keep authentication tokens fresh.

**If the bot needs raw audio in Docker or another headless environment,** set up PulseAudio, which the guide calls required for raw audio. Install `pulseaudio`, then write `~/.config/zoomus.conf` with this content:

```
[General]
system.audio.type=default
```

**If a method's signature differs in a new SDK version,** check return codes. The guide counts signature changes among the common breaking changes, and it illustrates them with `subscribe(user_id)` changing to `subscribe(user_id, type)`.

**If the SDK returns an error code,** parse it. The checklist advises parsing error codes so that the bot can adapt its behavior.

**If a problem appears on one SDK version only,** logs are the checklist's tool for it. It says to log everything for debugging version-specific issues.